Each support ticket has different text, while the instructions that tell Claude how to classify it stay the same. In Python, an f-string template handles this by filling the ticket into a slot marked with XML tags. The template is stored in `classification_prompt` inside a function called `classify_support_request`, whose parameter `ticket_contents` supplies the text. An abbreviated form follows:

```python
def classify_support_request(ticket_contents):
    classification_prompt = f"""Here is the customer support request you need to classify:

        <request>{ticket_contents}</request>
        """
```